**Claude in Chrome (Beta)**

Claude in Chrome is a Claude Code feature that lets you control your browser directly from Claude Code. It works together with the Chrome extension found at https://claude.ai/chrome. The feature was added in Claude Code 2.0.72, released December 17, 2025, and was labeled Beta at that release.